**Connections that give out before Claude finishes reasoning**

Responses take more time when Claude thinks, and an application should expect that. For the hardest problems the wait becomes a reliability issue: once thinking passes about 32,000 tokens, a Claude API request may hit a timeout or a connection limit before it completes. Work of that size should be submitted another way, through batch processing.